**Edge-case scenarios in the breakouts**

Edge-case scenarios are deliberately tricky cases built into several breakouts, the agent-assembly exercises of the Python Claude Agent SDK workshop (`anthropics/agent-sdk-workshop`). Each one rewards careful prompting. They exist because making an agent give some answer is trivial, while the interesting work lies in making it give the right answer when the obvious move is wrong. Examples are case T-1050 in customer-support, account A-2201 in account-intelligence and the checkout incident in sre-agent.